The contact-center/web skill belongs to the partner-built Zoom plugin in Anthropic's knowledge-work-plugins GitHub repository, a Claude plugin for planning, building and debugging Zoom integrations. Its subject is the Zoom Contact Center SDK for Web. The skill's description names four uses: web chat, video and campaign embeds; engagement event handling; app-context integrations; and Smart Embed `postMessage` workflows. Its file is `partner-built/zoom-plugin/skills/contact-center/web/SKILL.md`.